Four developers at a game studio are trialling Claude, and Marcus, who manages their machines, has chosen one shared credential so that nobody signs in individually. For Claude Desktop on 3P with Google Cloud's Agent Platform (formerly Vertex AI), that means a service-account key, prepared in five steps:

1. Create a service account in the Google Cloud project.
2. Grant it the **Vertex AI User** role (`roles/aiplatform.user`).
3. Download its JSON key.
4. Distribute the key file to a fixed path on each device through device-management tooling.
5. Set `inferenceVertexCredentialsFile` to that path.

Marcus keeps this to the trial. The key is a long-lived secret on every device, the shared account gives no per-user Cloud Audit Logs identity, and the approach is not recommended for broad rollout.